**Turning on US-only inference in Claude Enterprise**

Claude Enterprise's US-only inference setting, which keeps inference on US servers, is off by default. It is turned on in Organization settings > Data and privacy > US-only inference. Anthropic gives a caution for two groups: organizations whose contract includes US-only terms, and organizations that previously opted out of global routing. They should contact their account team to confirm their settings and pricing before making changes.